Output that stops with no stated reason is itself a clue when a runner exits in a Claude Code self-hosted environment (public beta on Team and Enterprise plans). A process killed from outside, such as one the host or orchestrator stopped for going over a memory limit, leaves no explanation in its output. So when you find neither a `[runner:fatal]` line nor an `error:` line at the end, investigate whether the host or orchestrator ended the runner.